**`metadata` in Create Agent (Claude Managed Agents)**

`metadata` is an optional body parameter of the Claude Managed Agents Create Agent endpoint, `POST /v1/agents`, which is in beta and requires the `managed-agents-2026-04-01` beta header. It attaches arbitrary key-value pairs to the agent as a map of strings. An agent can carry at most 16 pairs, each key can be up to 64 characters, and each value can be up to 512 characters.

```json
{
  "metadata": {"team": "support", "stage": "pilot"}
}
```